Keeping an API key away from unauthorized hosts is the reason that limiting domains is strongly recommended on `environment_variable` vault credentials in Claude Managed Agents (beta). When the destinations are known, set the credential's `networking` object to `"type": "limited"` and name them. When the caller contacts domains that can't be listed in advance, `"type": "unrestricted"` is the alternative. The list of hosts that are eligible to receive the substituted secret is the `allowed_hosts` array.